**Briefing: the OG for Google Ads plugin**

"OG for Google Ads: Manage, Audit & Report" is a plugin in the Claude marketplace, listed at claude.com/marketplace/plugins/og-for-google-ads-manage-audit-report. Its purpose is to let a user manage their live Google Ads account in plain words. The listing carries an "Add to Claude" link.

**What the listing says it does**

The marketplace listing names these tasks:

- auditing the account
- seeing which search terms waste budget
- adding negative keywords
- creating campaigns and ads
- changing budgets and bids
- researching keywords
- checking conversion tracking

Some of these tasks look at the account or gather information: the audit, the search-term review, keyword research and the conversion tracking check. The others alter it: adding negative keywords, building campaigns and ads, and adjusting budgets and bids.

**How changes are handled**

The listing states two behaviors that apply when the plugin alters an account. First, a campaign that the plugin newly creates starts paused. Second, account changes show a preview first. Both points matter for a tool that works on a live Google Ads account, where budgets and bids are among the things it can change.

**In one line**

By its listing's account, OG for Google Ads covers auditing, building and adjusting a live Google Ads account through plain-language requests, with new campaigns paused at the start and a preview shown ahead of account changes.